TROUBLESHOOTING.md, titled "DCF Model Troubleshooting Guide", is a file in the dcf-model skill of the model-builder agent plugin in Anthropic's GitHub repository anthropics/financial-services. DCF stands for discounted cash flow. The guide opens by stating when it should be read: if recalc.py shows errors, if valuation results seem unreasonable, or if the case selector (the cell that picks the scenario) is not working properly. Its path in the repository is plugins/agent-plugins/model-builder/skills/dcf-model/TROUBLESHOOTING.md.